# Change request: keep model reasoning and add per-session tags behind our model gateway

**System:** a self-hosted Claude Managed Agents server with `inference.provider: gateway` and `inference.gateway.format: anthropic-messages`.

**Problem.** `inference.thinking_binding` (`CMA_INFERENCE__THINKING_BINDING`) defaults to `true` on `anthropic` and `bedrock` but to `false` on `gateway`, where it is available only with the `anthropic-messages` format. It determines whether the server sends the `thinking.block_binding` field and the `thinking-binding-controls-2026-08-01` beta, so that earlier thinking returns to the model on each call. With it off, models that omit thinking text by default drop their earlier reasoning, and no error reports the loss. Separately, the gateway cannot yet tell which agent or session a call belongs to.

**Change.** The gateway now forwards both the field and the beta, which is the condition for enabling the setting on this provider. We add these keys and leave the existing gateway keys in place:

```yaml
inference:
  thinking_binding: true
  headers:
    x-metered: "true"
    x-session: { from: session_id }
    x-agent: { from: agent_id }
```

`inference.headers` has no default and no environment variable, so the map belongs in the settings file, and the server adds its headers to every model call. The `{ from: <source> }` form fills in a value for metering. `session_id` gives the session's ID, and `agent_id` gives the ID of the session's agent even when a subagent makes the call. `request_id` (the model call's ID) and `environment_id` (the ID of the session's environment) are also available.

**Risks.** Fixed header values must stay quoted. A bare `true` or `0042` is not text to YAML, and the server would refuse to start.

**Rollback.** Set `thinking_binding: false` if turns fail because the provider or gateway refuses the field or the beta. Not every refusal fails a turn, since for some the server resends the call without them.